**Troubleshooting: no `notifications/tasks/created` arrives (MCP SEP-1686 task design)**

*Scope.* This entry describes the design in SEP-1686, the Model Context Protocol (MCP) tasks proposal created 2025-10-20. That proposal is preserved as a historical record of the experimental tasks feature in the `2025-11-25` specification. The draft specification moves tasks to the `io.modelcontextprotocol/tasks` extension (SEP-2663), and the current specification is authoritative.

*Symptom.* A client adds task metadata to a request, so that it can fetch the result later by task ID, and waits for the `notifications/tasks/created` notification. The notification never comes.

*Likely cause.* In the SEP-1686 design, only a server that supports tasks sends `notifications/tasks/created`, and it does so to let the client begin polling for results. A server without task support sends nothing of the kind and answers through the original request's response. Support can also be partial: the proposal let a server offer tasks on some requests and not on others, and let it adopt them incrementally, beginning with high-value request types. A notification for one request therefore does not promise one for another.

*Fix.* The client should not wait on the notification alone. SEP-1686 described a race between two paths:

1. Wait for the response to the original request.
2. Wait for `notifications/tasks/created`, then poll for the result.

Whichever path finishes first supplies the result. This race degrades gracefully with no capability negotiation and no version detection.

*What is unnecessary.* A joint release with the server's maintainers is not needed. The proposal expected clients to use tasks opportunistically where they are supported, with no coordination between client and server updates.